An independent developer adapting an agent harness needs each new session to ignore the leftover status of the last one. Sessions that resume earlier work should be left untouched. She looks for code that separates the two cases.

The archived anthropics/riv2025-long-horizon-coding-agent-demo repository handles it in `bedrock_entrypoint.py`. A finished session leaves `desired_state: "pause"` in `agent_state.json` on EFS, which persists across container restarts. The applied fix deletes the file before the background thread starts, for fresh sessions only:

```python
# Before starting the background thread (only for fresh sessions, not resume):
if not resume_session:
    for stale_path in [
        AGENT_RUNTIME_DIR / "generated-app" / "agent_state.json",
        AGENT_RUNTIME_DIR / "agent_state.json",
    ]:
        if stale_path.exists():
            stale_path.unlink()
            print(f"🧹 Removed stale agent_state.json at {stale_path}")
```

Deletion works because `claude_code.py`, on finding the file absent, creates it fresh with `desired_state: "continuous"` on startup. Both locations are checked, and resumed sessions skip the cleanup.